**Runbook: escalating effort during a long Claude Fable 5.2 session**

*Applies to:* agent conversations on Claude Fable 5.2 or Claude Mythos 5.2 through the Messages API. Effort is the level, set in `output_config`, that decides how many tokens Claude spends.

**Before the session**

- Start at `high`. In general this level spends as many tokens as excellent results require, and on these two models most of the capability gain is present there.
- Set a large `max_tokens`. It is a hard limit covering thinking and response text together, and `high` and above need the room.
- Confirm that the platform supports per-message effort. Only supported platforms do.

**When a step is unusually hard**

Raise the level with a per-message `output_config`. Changing effort this way preserves the prompt cache. Claude Opus 5.6 offers the same mechanism, also on supported platforms.

Choose `xhigh` only if the step belongs to your hardest long-running coding or agentic work and you have measured a gain. The level is generally intended for tasks lasting over 30 minutes with token budgets in the millions, but on Claude Fable 5.2 the benefit above `high` is uneven and varies by task.

**When someone asks for `max`**

The only constraint on spending at `max` is the output token limit, and its general purpose is the deepest possible reasoning and analysis. Claude Fable 5.2 at `max` disregards token cost, runs slower and costs more than at `xhigh`, and often gains little. Approve it for measuring the model's ceiling, or for the rare task where neither time nor tokens matter.

**When steps turn routine**

Step down to `medium` or `low` if your evals show that quality holds for that kind of step.